Calls from a freight-tracking service written in TypeScript keep going through the wrong Google Cloud project. The team has two project variables in its deployment settings and doesn't know which one counts.

The service uses the beta `AnthropicGoogleCloud` client for Claude Models on Google Cloud (Anthropic managed), the Claude API that Anthropic operates behind Google credentials. That client looks for the project ID in a fixed order:

1. `ANTHROPIC_GOOGLE_CLOUD_PROJECT`
2. `GOOGLE_CLOUD_PROJECT`
3. If neither is set, the project reported by Application Default Credentials (the Google mechanism that supplies the client's access token), provided the credential type carries a project.

The freight team had left an old value in the first variable, so the correct `GOOGLE_CLOUD_PROJECT` was never read. They fix the variable that comes first:

```bash
export ANTHROPIC_GOOGLE_CLOUD_PROJECT=freight-prod
```